**Q: I contribute to a GitHub repo where I have no push access. Claude Code was tending my pull request until a maintainer left a review, then it quit. Bug?**

That's expected behavior. The tending you saw is a watch, Claude's ongoing work on a pull request that starts after `/ship`'s review or when you type `/steward`. On GitHub, a watch isn't possible when two conditions are both true: you lack push access to the repository the pull request targets, and someone else has left a comment or a review. If both conditions already hold, the watch never starts. If they become true partway through, as with your maintainer's review, the running watch ends. `/ship` is still able to review your change in this situation.